**Q: I need another writable directory in an OpenShell sandbox that's already up. As I understand it, file rules are fixed once it has started?**

That's right. The NVIDIA OpenShell quickstart for Claude Managed Agents (`anthropics/claude-quickstarts`) states that no command changes `filesystem_policy`, `landlock` or `process` on a sandbox that has started. These are parts of the sandbox policy, and Landlock is the Linux kernel feature behind the filesystem rules. The `openshell policy update` command handles network rules only.

To get the extra directory, add the path to `read_write` in `policy.yaml` and create a new session. The quickstart's `on-work.sh` script reads that file when it creates a sandbox, so the edit reaches new sandboxes and not the existing one.